**The thinking display and related response steps for Claude Sonnet 5.6**

The thinking display is a setting to configure on Claude Sonnet 5.6 when an app shows thinking text or the text that appears between tool calls. It sits beside two other response steps that hold for every starting model. Response code handles thinking blocks, the parts of a response that hold the model's thinking. In addition, an app shows progress and avoids timeouts if it streams thinking summaries, uses LiteLLM, or has a client that waits for text.